**Our login page is internal. Since Claude reaches our MCP server through an MCP tunnel, surely Claude fetches the login page for members too, wherever they are?**

Claude doesn't fetch it. In Claude Enterprise, OAuth sign-in to a tunneled MCP server has two callers, and the authorization endpoint (the sign-in URL of your identity provider) belongs to the member's browser. Reachability is therefore judged from the member's device. The endpoint must either be public or sit on a corporate network that the device is on.

With an internal login page, a member whose laptop is on the corporate network meets that condition, and a member whose device is off that network doesn't. Moving the page onto a tunnel hostname won't help, since those hostnames accept connections only from Claude.